When `auth.claude.com` answers a pushed authorization request (the back-end POST to `/v1/oauth/par`) with an error, don't redirect the user's browser. This rule applies to Sign in with Claude, a beta service. In Python with `httpx`, order the code so that the status is tested first and `request_uri` is read only afterward; the call that does the testing is `raise_for_status()`.

```python
response.raise_for_status()
par = {"request_uri": response.json()["request_uri"]}
```